**`runner.setRequestOptions()` and the abort signal (Anthropic TypeScript SDK)**

`setRequestOptions()` is a method on the `BetaToolRunner` returned by `anthropic.beta.messages.toolRunner()`. Called with a `signal`, it sets the runner's `AbortSignal` or updates one that was given earlier, so cancellation does not have to be configured at creation time. The runner passes its signal to API calls and to tool `run` methods, and `controller.abort()` triggers it.

```ts
const controller = new AbortController();
runner.setRequestOptions({ signal: controller.signal });
```